**Completed agents rerunning from an unedited script**

If you relaunch a Claude Code dynamic workflow without changing its script and finished agents run again instead of returning saved results, check your version and the script's shape. Older releases could do this when every item in a `pipeline()` call, or every task in a `parallel()` call, ran several agents rather than one. The remedy is to update Claude Code, which takes effect for new runs. The behavior affected versions before v2.1.305.